Hannah is a controller who has never set up a compiler. She would like to adjust how month-end variance commentary is worded, and she worries that changing Anthropic's financial-services templates will need a developer to rebuild something afterwards.

No rebuild is involved. Everything in the GitHub repository anthropics/financial-services, called Claude for Financial Services, is file-based. The files are markdown and JSON, and there is no build step.

In practice, the pieces Hannah might touch are text files. An agent's scope is set in `agents/<slug>.md`, a markdown file. The data connectors, which are MCP servers that link Claude to data, are kept in the JSON file `plugins/vertical-plugins/financial-analysis/.mcp.json`. A firm's terminology, processes and formatting standards go into skill files. Hannah can open the relevant file and edit its text without compiling anything.